**Recording which workspace an agent session lives in**

*We start Claude Managed Agents sessions from several services, each with its own key, and later lose track of where a given session was created. Can we capture that up front?*

Yes, at creation time. The response that creates a session carries the `anthropic-workspace-id` header, and its `wrkspc_` value is the workspace the session belongs to. Save it with your own record of the session.

You read it with the same raw-response header accessors used for the Messages API. In the Python SDK, a Messages request made with `client.messages.with_raw_response.create(...)` returns a response on which `response.headers.get("anthropic-workspace-id")` gives the ID. Those accessors also work on other Claude API endpoints, the Claude Managed Agents APIs among them.